`aws-external-anthropic` is the IAM service prefix of Claude Platform on AWS, which relies on AWS Identity and Access Management (IAM) for access control. Every API route on the platform corresponds to an action in this namespace. Written in full, an action joins the prefix and the action name with a colon, as in `aws-external-anthropic:CreateInference`. Managed policies are also available and cover common access patterns.